# Two GKE version numbers that shape a Claude Managed Agents install

Self-hosted Claude Managed Agents relies on the Agent Sandbox controller to run sandbox pods, and on Google Kubernetes Engine (GKE) that controller comes as an add-on. Two GKE versions divide the possible clusters into three ranges.

**Below 1.35.2-gke.1269000.** The add-on needs at least that version, so these clusters are too old.

**From 1.35.2-gke.1269000 up to, but not including, 1.36.3-gke.1767000.** The add-on works, and the install uses its `v1alpha1` API. The risk in this range is an automatic GKE upgrade, which can break the sandboxes. An operator who installs the latest release here holds automatic upgrades, completes the install, and then migrates the sandboxes while the hold is still in force.

**1.36.3-gke.1767000 and later.** For a new install of the latest release, this is the range to reach first, if the cluster can be upgraded. It brings a tooling constraint: Helm 4.0.0 through 4.1.0 should be avoided. Those versions hide the problem at first, because the sandbox chart installs and only a later `helm upgrade` can be refused.

In either supported range, one command turns the add-on on:

```bash
gcloud beta container clusters update <cluster> --enable-agent-sandbox
```

A cluster where the add-on was already on needs a check for whether migration is required, and having no sandboxes doesn't excuse it from that check.

Release 0.16.0 is the exception to the advice about upgrading first. Anyone installing that release stays on GKE 1.35 and holds automatic upgrades, since GKE can't return a cluster to an earlier minor version once it has moved on.